A news digest service uses Claude to search the web each morning. Its developer already flags failures of his own functions, and he is drafting a handler that would report a dropped search connection to Claude in the same way.

That handler isn't needed. Web search on the Claude API is a server tool, which Claude runs internally. Sending a `tool_result` with `is_error` set to `true` is how you report failures of client tools, the ones your code runs, and you don't send such results for server tools. When a server tool hits an error, such as a network issue during web search, the API returns the error inside that tool's result block. In most cases Claude then carries on with another approach or explains the problem to the user.